A designer is styling a page where reviewers accept or decline edits to a text, and he needs exact values for the three kinds of highlighted line. The document-critique template in the playground plugin of Anthropic's claude-plugins-official GitHub repository supplies them:

```css
.doc-line.has-suggestion {
  border-left: 3px solid #bf8700;  /* amber for pending */
  background: rgba(191, 135, 0, 0.08);
}

.doc-line.approved {
  border-left-color: #1a7f37;  /* green */
  background: rgba(26, 127, 55, 0.08);
}

.doc-line.rejected {
  border-left-color: #cf222e;  /* red */
  background: rgba(207, 34, 46, 0.08);
  opacity: 0.6;
}
```

The `.doc-line.has-suggestion` rule sets a 3px solid left border in amber `#bf8700`, the color for pending. The `.doc-line.approved` rule changes the border color to green `#1a7f37`, and `.doc-line.rejected` changes it to red `#cf222e` and lowers opacity to 0.6, so declined lines look faded. Each state also gets a background tint of its own color at 0.08 alpha.